**Replaying a session to see where "never mind" landed**

A smart-home voice assistant hands longer chores to Claude Managed Agents and sends `user.interrupt` when someone says "never mind". To debug a chore that stopped at an odd moment, the developer built a replay viewer that jumps to events by ID. For the interrupt, the jump goes nowhere.

In the current implementation, interrupt events may have empty IDs, so a lookup by ID cannot be trusted for them. The viewer should locate the interrupt by its `processed_at` timestamp together with the IDs of the events around it in the list from `GET /v1/sessions/{id}/events`.

Sometimes there is nothing to find. An interrupt sent while the session is paused at its budget, with all threads stopped at the spending cap, is accepted and ignored. That event is never persisted and does not appear in the list.